**The `format` prompt definition in a Python MCP server**

The `format` prompt shows the basic structure of a prompt definition in a Python Model Context Protocol (MCP) server. The decorator gives the prompt its name and description. The function `format_document` takes one string argument, `doc_id`, described with `Field(description=...)`, and its return type is `list[base.Message]`.

```python
@mcp.prompt(
    name="format",
    description="Rewrites the contents of the document in Markdown format."
)
def format_document(
    doc_id: str = Field(description="Id of the document to format")
) -> list[base.Message]:
    # Return a list of messages
```